A mobile app team has a spare Mac mini and wants an agent to run build scripts on it. They installed a recent Bash through Homebrew, yet the agent's commands still run under an old shell. The network admin also asks which inbound ports to open.

The team is using the `ant` CLI worker for self-hosted sandboxes, a beta Claude Managed Agents feature in which a worker process on your host executes the agent's tool calls. The host must run Linux or macOS and have Bash at exactly `/bin/bash`. On macOS, the worker's bash tool uses the system Bash 3.2 at that path, regardless of any newer Homebrew version, which explains the old shell.

The admin can leave inbound ports closed, since the worker needs only outbound HTTPS. If the team later uses memory stores on macOS, the host has to be prepared first.